# Color in a Seaborn Heatmap

A heatmap shows one metric across two dimensions by shading a grid of cells, so color carries most of its meaning. The data-visualization skill in Anthropic's Data Analyst plugin (repository anthropics/knowledge-work-plugins) gives a pattern for drawing one, where `df` is a pandas DataFrame:

```python
import matplotlib.pyplot as plt
import seaborn as sns

fig, ax = plt.subplots(figsize=(10, 8))

pivot = df.pivot_table(index='row_dim', columns='col_dim', values='metric', aggfunc='sum')

sns.heatmap(pivot, annot=True, fmt=',.0f', cmap='YlOrRd',
            linewidths=0.5, ax=ax, cbar_kws={'label': 'Metric Value'})
```

The reshaping comes first. `pivot_table` sums `metric` for each pairing of `row_dim` and `col_dim`, and seaborn then draws the result on a 10×8 figure with annotated cells, 0.5-wide lines between them and a color bar labeled "Metric Value".

The shading follows the skill's first color principle, which is that color should encode data and not decorate. A companion rule covers emphasis: the key insight gets a bright accent color, and everything else turns grey.

Which scheme to use depends on the kind of data. Sequential data, meaning ordered values, calls for a single-hue gradient running from light to dark. Diverging data, which has a meaningful center, calls for two hues with a neutral midpoint. Categorical data takes distinct hues, and the skill sets the limit at 6–8 before a chart gets confusing.

The skill also warns against using red and green alone. It states that 8% of men are red-green colorblind, and it recommends blue and orange as the primary pair.